On her first day wiring Claude into a museum audio-guide backend, a Python developer wants the smallest possible test proving that her AWS account can reach the model. The project uses Claude Platform on AWS, where Anthropic runs inference and AWS provides authentication and billing.

The fitting tool is the Python SDK's `AnthropicAWS` client, which is in beta and installs with `pip install -U "anthropic[aws]"`. It signs requests, builds the regional base URL and sends the workspace header. Once account setup is complete, credentials are available, and `AWS_REGION` and `ANTHROPIC_AWS_WORKSPACE_ID` are set in the environment, this Messages API call to Claude Opus 5.6 is enough:

```python
from anthropic import AnthropicAWS

client = AnthropicAWS()

message = client.messages.create(
    model="claude-opus-5-6",
    max_tokens=1024,
    messages=[{"role": "user", "content": "Hello!"}],
)
print(message)
```